A `budget` of type `"limit"` is a hard cap on the spend of one Claude Managed Agents session. Its shape is `{type: "limit", max_list_cost: {amount, currency}}`, and `amount` counts cents, so `"500"` means $5. It must be part of the create request. Afterward an existing budget can be changed or removed, but a session created without one can never gain one.

```ts
const session = await client.beta.sessions.create({
  agent: agent.id,
  environment_id: environmentId,
  budget: { type: "limit", max_list_cost: { amount: "500", currency } },
});
```